**Sometimes I just want to ask something quickly or rough out a paragraph. Which Claude product is that, and is it only for the researchers on our team?**

That is Claude Chat, the chat interface available at Claude.ai, and it runs in the browser, on desktop and on mobile. It suits quick queries, conversational drafting and day-to-day questions. It isn't limited to researchers: Anthropic's Claude Science product guide lists its primary users in a life sciences organization as all staff. The guide offers two examples. A medical writer might use Claude Chat to pressure-test a mechanism-of-action narrative, and a discovery scientist might have it summarize a stack of papers ahead of a program review.